`GET /v1/organizations/users/{user_id}` returns a single member of a Claude Enterprise organization, identified by the member ID in the path. It is part of the Admin API and requires an Enterprise Admin API key with the `read:members` scope. The matching method in the Python SDK is `client.organization.users.retrieve`, shown here reading three fields of the result:

```python
client = anthropic.Anthropic()

user = client.organization.users.retrieve("user_01AbCdEfGhIjKlMnOpQrSt")

print(f"id: {user.id}")
print(f"email: {user.email}")
print(f"role: {user.role}")
```